**Q: Evaluation meeting coming up. Claude flagged several weak arrows in our theory of change. How do I turn that into something measurable?**

Ask for a single measure per weak arrow. An arrow is the link between two boxes in the causal chain, and a weak one rests on a shaky assumption. In the same chat, write:

"For each of the arrows you flagged as weak, give me one thing I could measure this year to know whether the assumption is holding."

Claude takes the assumptions it marked as shakiest and proposes one concrete thing to track for each. The result converts your theory of change into a data plan that you can bring to the evaluation conversation.